Can the release that you ran before the upgrade still work with the database as it is now? For an operator of self-hosted Claude Managed Agents, the answer picks the rollback method: yes points to redeploying the old release, and no points to restoring a database backup. The question matters because the step that altered the data, the upgrade's database migration, is irreversible, so you can't convert the database back to its earlier form.